`updated_at` and `created_at` don't line up exactly between Anthropic's Safety Cases API, a beta part of the Compliance API, and Safety Case files, which Anthropic can write to a bucket in your cloud account. API times include fractions of a second, as in `2026-11-23T18:42:07.106255Z`, while file times are whole seconds and a file's `created_at` can be slightly earlier. In the API, `updated_at` also changes when a Safety Notice, a message from Anthropic, names the case. In a file, it changes only when Anthropic writes the file.